**Q: Which parts of a refused Claude response should my parser read if I plan to retry with fallback credit?**

Read `stop_details`. With the `fallback-credit-2026-07-01` beta on the Messages API, a refusal's `stop_details` has `type` set to `"refusal"` and carries two fields meant for the retry. `fallback_credit_token` is the token, and you copy it into the request parameter of the same name on the retry. `fallback_has_prefill_claim` tells you whether the fallback model can continue the partial answer; `true` means it can.

Have the parser tolerate a missing token, because some refusals don't include one. Retrying without a token carries a cost risk: server tools can run a second time and be billed a second time.